When content gets to Claude purely as text, its classification may not be reported anywhere in the Compliance API. With code execution turned off in a chat, an attached Word or PowerPoint file falls into this group. So does either file type inside a claude.ai project, along with text supplied by Claude connectors. For such content, the Activity Feed, chat messages, and file metadata all show no Microsoft Purview sensitivity labels, the beta feature for Claude Enterprise organizations.